Code that handles member roles from `GET /v1/compliance/organizations/{org_uuid}/users` in the Claude Compliance API should expect eleven strings. Three end in "owner": `owner`, `primary_owner` and `parent_org_owner`. Three end in "admin": `admin`, `membership_admin` and `parent_org_admin`. The remaining five are `billing`, `claude_code_user`, `developer`, `managed` and `user`. One of them fills the `organization_role` field for each member that the List organization users endpoint returns.